**Trying out a plugin that is still being written**

An author building a Claude Code plugin has a folder of skills, agents, hooks, or MCP server definitions and wants Claude Code to load it during development. Listing the plugin in a marketplace first, meaning a catalog with a `.claude-plugin/marketplace.json` file, is not required for that. Claude Code can load the plugin directly from the folder where it sits, and the flag that does this is `--plugin-dir`.